When a conversation depends on another public channel, such as an incident channel, someone used to have to ask Claude to watch it. That request stopped being the only trigger with a change that has Claude begin watching related public channels unprompted. Anthropic listed the change under Claude Tag in the changelog entry for Claude Code 2.1.273.